**When an `sshTransport` change takes effect**

`sshTransport`, the Claude Desktop key that chooses the SSH client, takes effect at different times depending on its origin. An open app applies a change in the Windows registry at its next configuration check. From a bootstrap server or the Enterprise Admin Console, an open app applies a new value only if it is `builtin`, and only once two configuration checks in a row return it. Other values apply, at the latest, once the app has been reopened and has downloaded the configuration.